Token count alone does not decide whether to summarize the older part of a Claude conversation: there must also be an older part to send. A conversation with two turns, both of them kept, leaves nothing to summarize. Anthropic's Python example therefore demands more turns than it keeps, and it also demands that `response.usage.input_tokens + response.usage.output_tokens` exceed a threshold chosen near the real input budget. The latest reply is counted since it travels in the following request. These checks trigger the example's keep-tail compaction, a beta feature of the Claude API.